**Q: I assumed that blocking an MCP tool is always the safe option. If a hook depends on that tool and fails, the action gets stopped too, doesn't it?**

No. In Claude Desktop on 3P (third-party), when the `toolPolicy` (per-tool approval settings) of a `managedMcpServers` entry stops a hook, the action that the hook guards can still run. Blocking the tool can therefore remove the check and leave the action in place. A `blocked` value can stop a hook, and SSH sessions are stricter: there, anything other than `allow` set on the tool's exact name can stop it. For this reason, a tool that a hook relies on may need "Always allow", and for SSH sessions you should name the tool exactly rather than with a `*` pattern.